Dexter Horthy of HumanLayer traced his decision to go all in on the company's Claude Code workflow to one all-day pairing session with Vaibhav from BoundaryML (YC W23). "Vaibhav was skeptical at first, but after we spent 7 hours shipping what would normally be 1-2 weeks of work, he was sold," Horthy recalled. The session showed him that the workflow could work for other teams and other codebases.